**`tags` came back empty, so the project is untagged, right?**

*I'm building a report of projects that are missing a cost code. If the Claude Compliance API returns an empty `tags` object, can I list that project as having none?*

Not safely. In the response from `GET /v1/compliance/apps/projects/{project_id}`, `tags` is also empty when tags aren't served for that project. An empty map therefore doesn't always mean the project has no tags, and your report could wrongly include tagged projects.

When tags are served, the field maps the text of each tag key to the text of its value:

```json
"tags": {
  "cost_code": "CC-100"
}
```